**Environment key versus platform credentials**

The environment key is what a worker normally authenticates with in a Claude Managed Agents (beta) self-hosted sandbox, and you generate it in the Claude Console. A worker is the program that you run to execute the agent's bash and file tool calls. Two platforms replace the key: on Claude Platform on AWS and on Claude Models on Google Cloud (Anthropic managed), the worker presents the platform's credentials instead.